Who writes the prompt for the next agent, and who picks which agent that is? During a multi-agent run in Claude Managed Agents (beta), the agent that the session runs does neither, and individual results do not go to it. Results go to the program that agent wrote, which may forward one agent's output to another, choose the following agents, and compose their prompts. That program is the workflow, and its execution is a workflow run.